The Debrief Guide in the job-post-builder skill of Anthropic's small-business plugin includes a decision framework for the discussion that follows a candidate's interviews. It asks the interviewers to consider "Would we be excited to have this person on the team?" and not just "Did they clear the bar?" Clearing the bar is therefore not the only test the guide applies to a hiring decision.